Yuki, a research engineer, refreshed her plugins in Claude Code after one complained that its folder was missing. Some text came back, and she wants to know whether she is done.

She ran `/reload-plugins` to fix `Plugin directory does not exist`, a failure of a plugin hook (a command run on an event). The output has three readings:

* `Reloaded:` with no errors line means the plugin's hooks no longer point at the missing directory.
* `N errors during load. Run /plugin for details.` means she should open the **Errors** tab in `/plugin` and deal with the message shown there.
* A line ending `Run /reload-plugins --force to apply.` means nothing reloaded and the hooks keep failing.

In the third case she types this at the Claude Code prompt:

```text
/reload-plugins --force
```